Could an Azure customer use 1-hour prompt caching or extended thinking with Claude in November 2025? Both were available from November 18, 2025, along with 5-minute prompt caching, tool use, Agent Skills, the Files API, and PDF support. All of these were part of the full Messages API that came with the launch of Claude in Microsoft Foundry on that date.